# Architecture decision record: tools for a travel-booking agent on the Claude API

**Context.** The agent researches itineraries, books them through an external airline API and emails travelers. Claude emits tool calls, and our harness (the application code that receives and runs those calls) carries them out. Claude does not know where our security boundary lies, which actions need approval, or what our interface looks like. Those concerns belong to the harness, and the shape of each tool call limits what the harness can do about them.

**Decision 1: keep bash as the base.** A bash tool, which lets Claude run shell commands, covers the wide range of routine work. We add a dedicated tool, meaning one built for a single action with typed arguments, only where we must gate, render, audit or parallelize that action.

**Decision 2: promote the irreversible actions.** Reversibility is our test. Calling the airline's API, messaging a traveler and deleting a saved trip are all hard to undo, so each becomes a dedicated tool held behind user confirmation. A call to `send_email` is easy to recognize and hold. The same message sent as `bash -c "curl -X POST ..."` offers no such handle.

**Decision 3: make asking the traveler a tool.** A choice between three flights deserves its own interface. Claude Code sets the precedent: it promotes question-asking to a tool so that the question appears as a modal with options, and so that the agent loop stays blocked until an answer arrives. Our version follows that pattern, and the agent waits for the traveler's choice before it continues.

**Consequences.** We maintain four dedicated tools alongside bash. The approval policy is written and enforced in harness code.